Priya manages operations for a small design studio and keeps a short internal sheet describing each add-on the team uses with Claude. A colleague has asked for one that looks up Airbnb stays for client visits, and Priya needs to write down exactly what it exposes.

The add-on is Airbnb Search & Listings, a Desktop Extension in the Claude plugin marketplace. Its listing names two tools:

```
airbnb_search
airbnb_listing_details
```

The pair lines up with the two jobs in the extension's description: searching Airbnb listings with filters such as location, dates, guest count and price range, and getting detailed information about a specific property, including amenities, policies, location details and highlights. Priya's entry can be brief, recording the extension's name and the two tool names, `airbnb_search` and `airbnb_listing_details`.